Some customers supply an encryption key from their own cloud account along with their bucket, and others supply only the bucket. When a company on Claude Platform has registered such a key, it attaches the key in the Admin API request that creates the customer's Enterprise Frontier Safeguards workspace, and it can never detach it. With no registered key, the company leaves the setting out. The field is `external_key_id`, written `externalKeyId` in Java, `externalKeyID` in PHP, and `ExternalKeyID` in C# and Go.